`patch` is the object inside a TypeScript Agent SDK `task_updated` message (`SDKTaskUpdatedMessage`) that describes how a background task changed. All six of its fields are optional, so any of them can be missing from a given message. `status` takes one of five values. `end_time` is a Unix epoch timestamp in milliseconds, which makes it directly comparable with `Date.now()`.

```typescript
patch: {
  status?: "pending" | "running" | "completed" | "failed" | "killed";
  description?: string;
  end_time?: number;
  total_paused_ms?: number;
  error?: string;
  is_backgrounded?: boolean;
};
```